**Q: I'm new to Manufact, and a teammate wants to join me there. Can the Manufact plugin for Claude help with inviting people? And what if I invite the wrong person?**

The Manufact plugin has tools for both situations. Inviting a member is covered by `invite_org_member`, and cancelling an invitation is covered by `cancel_org_invitation`. A third tool, `list_org_invitations`, lists invitations. In these names, "org" is short for organization. The plugin, listed in the Claude marketplace for deploying, monitoring and managing MCP servers and MCP Apps in Manufact, has five organization tools in total:

```
list_organizations
get_organization_stats
invite_org_member
list_org_invitations
cancel_org_invitation
```

The first two, `list_organizations` and `get_organization_stats`, concern organizations and their stats, while the last three concern invitations.